ChatPlace, an AI growth platform for Instagram creators, named video as its next step at the time of Anthropic's case study. The plan was to extend its script-to-publication pipeline so that the same conversation that produces a carousel post would generate short-form Reels. ChatPlace was also working on knowledge retrieval architectures as its AI Agent product, which handles direct messages and comments, scales across thousands of concurrent accounts and millions of conversations. The aim was to surface relevant context from large, multi-account databases without sacrificing response quality or speed.